During a copy review, three near-identical labels are easy to mix up because they differ only in the final noun. When that noun is "account" or "identity", as in "Link your Claude account" and "Link your Claude identity", the label is listed for signing in with Claude and not for billing. When the noun is "organization", the label is absent from the six sign-in phrases, because "Link your Claude organization" belongs to the Linked billing button. Both buttons are part of the Claude Platform OAuth beta, which may change.